A backend developer is building an internal assistant app that has to reach three systems: a ticket tracker, a calendar and a file store. Each one is exposed as a Model Context Protocol (MCP) server. Her first sketch has a single connection object that juggles all three, and the routing logic is already getting tangled.

MCP divides this work differently. Her app is the host application, and it instantiates MCP clients, the protocol-level components that communicate with particular MCP servers. Each client handles one direct communication with one server. For three servers, her host therefore creates three clients: one for the tracker, one for the calendar and one for the file store. The host coordinates them and manages the overall user experience. If a fourth server joins later, the host instantiates a fourth client to talk to it.